A brand manager's team checks alcohol ads for a responsible-drinking line with a pattern match, and it misses wording that nobody listed in advance. The Claude Cookbook guide "Content policy enforcement with Claude" shows another route. It compares a ruleset that Claude compiled from policy prose with a hand-written one, `rules.golden.json`. The compiled version typically covers the same clauses but often leans more on derived fields, which are fields the model judges during extraction. In the guide's run, `responsible_drinking_message_present` was such a field, judging the message by meaning instead of with a brittle regex.

That is arguably better, but it moves more surface onto model judgment. Because the rules are an artifact, the manager can read the JSON and review the trade-off herself. The guide's policy is made up and isn't compliance guidance.